Trying to trim a bill, a developer of a tabletop campaign journal deletes Claude's reasoning from every second turn of long sessions, keeping the ones that seem important.

Two Claude API rules bear on this. First, sending thinking blocks back on a later user turn is recommended. The API keeps or strips them according to the model and bills only the ones it keeps, so blocks it strips cost nothing. Second, leaving out earlier turns' thinking is allowed outside a tool loop, but not for a block that sits between two blocks that are kept. Alternating deletions create exactly those gaps.

The simplest approach is to return each response's `content` unchanged and let the API choose. If the journal still trims, it must leave no hole between retained blocks, and it must send every thinking block of the turn in progress when returning tool results.